**Our hosting panel offers PHP 8.0 and 8.1. Which do I pick if the site will use Anthropic's Claude library?**

Pick 8.1. The Anthropic PHP SDK, which is the PHP library for calling the Claude API, requires PHP 8.1.0 or higher, so 8.0 falls below the minimum.

Three conventions shape the code you'll write with it. Optional arguments are passed as named parameters, such as `maxTokens: 1024`. Structured inputs are value objects, which are best created through a static `with` constructor like `Base64ImageSource::with(data: 'U3RhaW5sZXNzIHJvY2tz', ...)`. Builder patterns are available as well, for example `(new Base64ImageSource())->withData('U3RhaW5sZXNzIHJvY2tz')`.